The kickoff meeting for a spring product launch left Renee with two pages of half-sentences, arrows, and ideas that people shouted over each other. The agency expects something presentable from her, and she normally spends hours copying scraps into an old template and smoothing the wording.

Building a campaign brief is one of the example tasks for Claude Cowork, the product for handing work to Claude and reviewing what comes back. The task turns rough notes into a formatted campaign brief. Rough notes are the expected input, so Renee can start from the pages she already has. She gives Claude the notes, briefs it on the task, and steps away. The formatted brief is waiting for her review when she returns, and she checks it before sending it to the agency.